**Worked example: asking Claude about contracts stored in Ironclad**

Suppose a contracts manager has added the Ironclad Contracts plugin to Claude and wants to review upcoming expirations. The plugin connects Claude to Ironclad's MCP (Model Context Protocol) server, which lets Claude search the Ironclad contract repository and workflows from a plain-language request.

*Step 1: ask about dates.* The manager types one of the example questions given in Ironclad's marketplace listing: "which MSAs are expiring in the next 90 days". (An MSA is a master service agreement.) By Ironclad's account, the right contracts and answers are returned instantly.

*Step 2: ask about clauses.* A second example from the same listing targets contract language instead of dates: "show me vendor agreements with termination for convenience clauses".

*Step 3: read the results in light of permissions.* Both searches run as an extension of Ironclad's contract search, and the results are automatically limited by the manager's own permissions. A colleague asking the same question gets results scoped to that colleague's permissions. Ironclad's stated benefit of this search is less time spent looking and more spent acting on the findings.

*Step 4: record an obligation.* Having found a contract that needs follow-up, the manager asks Claude to create a contractual obligation tied to its Ironclad record. An obligation carries a type, name, description, status and owner, and it can later be read, listed or updated. This step depends on two conditions. The Obligation Management tools require Ironclad's Obligations add-on, and access to obligations follows the same repository-record permissions that apply in the Ironclad product.